**`org-plugins` MCP servers under `disableSideloadFlags`**

`disableSideloadFlags`, once deployed to a device through MDM, OS-level policy or a managed settings file, stops the Claude desktop app from passing its app-managed plugins to local Code and Cowork sessions. In Claude Desktop on 3P, one piece is unaffected: MCP servers from plugins deployed to the device's `org-plugins` directory stay available in both kinds of session. The reason is that the desktop app connects to those servers itself.